A vendor sells a marketing-copy workspace built on Claude Platform, where client companies write their own prompts and receive free-form drafts. The developer expects that once the vendor's application to Anthropic's safeguards program is approved, all client accounts will be included.

They won't be. Because outside people prompt the model and get open-ended responses, the workspace is a promptable offering. The application for Enterprise Frontier Safeguards (EFS, in beta) covers the vendor's internal use but doesn't cover a promptable offering.

Each customer therefore needs to apply for EFS or apply for Legacy zero data retention (Legacy ZDR). The exception is when Anthropic lets the vendor check eligibility itself. Without that permission, the developer should build the per-customer application into onboarding. A company that its software vendor asks to apply for EFS uses the process for applying from a vendor's link.